**Two costs of changing the structured outputs format midway**

The structured outputs format, the schema that Claude API responses are held to, is costly to change once a conversation has begun. The first cost is compilation, since a new or changed schema pays a one-time wait while it compiles. The second cost falls on prompt caching: altering the format mid-conversation invalidates the prompt cache. Input that is no longer cached adds to time to first token, so both costs show up as latency.